# The `ant` CLI compared with `curl`

The Anthropic CLI, run as `ant`, gives every Claude API resource a shell subcommand. Anything it does could also be sent as a raw HTTP request with `curl`, but the CLI takes over several chores that `curl` leaves to the person typing.

**Request bodies.** A `curl` call needs hand-written JSON. With `ant`, the body is assembled from typed flags or from YAML supplied on stdin. When part of a request already exists in a file, the `@path` notation inlines that file's contents, and it works both inside stdin bodies and inside structured flag values.

**Reading responses.** Shell users often pipe JSON into `jq` to pull out one field. The `--transform` flag does that job inside `ant`: it accepts a GJSON path, an expression that selects fields from JSON, and extracts what the path matches.

**Pagination.** List endpoints return their results in pages, and `ant` follows those pages automatically. Two flags are easy to confuse here. `--max-items N` caps the total number of results. `--limit` only sets the size of each page that the server returns, so it places no ceiling on the total.

**Beta headers.** Subcommands that carry the `beta:` prefix set the correct `anthropic-beta` header by themselves, so the header value never has to be typed.

| Chore | What `ant` offers |
|---|---|
| Build a body | Typed flags or YAML on stdin |
| Include a file | `@path` |
| Extract a field | `--transform` with a GJSON path |
| Cap a listing | `--max-items N` |
| Send the beta header | `beta:` prefix |